To finish a many-item job sooner on the Claude API, stop sending the items one after another. Tasks that don't depend on each other can be in flight together, and one request can carry multiple items if the task permits. Rate limits then set the bound on the job's duration. The second technique, packing, alters the model's input, so an evaluation should confirm that each item's result still holds up.